# Reading "request blocked" reasons in Claude Tag's federated agent access

When Claude Tag can't send a request with a federated credential, the failure carries an HTTP status and a one-line reason. Reasons that begin "request blocked" come with HTTP 403. The refusal is deliberate, so retrying doesn't help. Four of these reasons show how differently the causes are handled.

"request blocked: this credential's audience isn't registered as a gateway for this organization" describes a leftover. The gateway was taken out of the **Gateways** table, yet its connection remains in a bundle, and Claude can't obtain a token for an unregistered address. Registering the same address again keeps the gateway. Deleting the connection from its bundle drops it.

"request blocked: Google (gcp) credentials aren't enabled for this organization" describes an organization-level state. A bundle holds a Google Cloud identity, but Google Cloud federation is off for the organization. The remedy is to contact the organization's Anthropic account team.

Two more reasons come from the **Block requests that mint new credentials** checkbox, selected when the Google Cloud identity was connected. "request blocked: this credential has restrict_credential_minting set, so Google's credential-minting endpoints are refused" means Claude sent something the block rejects, such as a request creating keys, tokens, or other credentials. No change is required if Claude doesn't need that request.

A reason starting "request blocked: this credential has restrict_credential_minting set, so a POST with a form body is refused" concerns labeling. Claude's `POST` was marked as a form, which is what `curl -d` does unless the command sets a different `Content-Type`. Asking Claude to send JSON with `Content-Type: application/json`, or to use the body's real content type, resolves it.